Anthropic's forward deployed engineers report, in "How to prepare for AI-driven code modernization projects," that in their experience the directive for a promotion policy (the tiered path setting human review depth) is best issued from the top of the organization. They add that agreeing on it beforehand means responsibility for a bug that reaches production is shared rather than pinned on whoever approved the change. In regulated environments, individual approvers hesitate over lighter review because they carry the risk of a bad change, while leadership carries the larger risk of an aging system.